EU is the inference profile that routes Claude in Amazon Bedrock traffic across multiple regions within its geography. For the Messages API, all eight European regions list it next to the Global endpoint type: `eu-central-1` (Frankfurt), `eu-central-2` (Zurich), `eu-north-1` (Stockholm), `eu-south-1` (Milan), `eu-south-2` (Spain), `eu-west-1` (Ireland), `eu-west-2` (London), and `eu-west-3` (Paris). The regions `af-south-1` (Cape Town), `il-central-1` (Tel Aviv), and `me-central-1` (UAE) offer Global only.